Diego administers a Claude Team plan for an architecture firm. The firm's linked Claude Console organization holds two kinds of credit: the monthly Claude API credits that come with the plan and some credits that he bought earlier. He has been planning to save the monthly ones for a large job next quarter and spend the purchased ones first.

Neither part of that plan is possible. For the usage they cover, the monthly API credits included with Max, Ultra and Team plans are spent before any purchased credits. Unused monthly credits also expire at the end of each billing cycle, so they can't be stockpiled for next quarter. The purchased credits last longer, expiring one year from the purchase date. Monthly API credits can't be used in Claude Code or the Claude apps, so that work falls outside this spending order.